**Checklist: extended thinking to adaptive thinking**

The migration checklist for the Claude API has six items. It applies to models that offer adaptive thinking, such as Claude Opus 4.6, Claude Sonnet 4.6 and Claude Opus 5.6.

1. Remove `budget_tokens`, the fixed thinking budget, and set `thinking.type` to `"adaptive"`.
2. Set `output_config.effort` from your own evaluations.
3. Remove the `interleaved-thinking-2025-05-14` beta.
4. Read responses by block type, with or without thinking.
5. Set `display` if the application shows thinking text.
6. Check that `max_tokens` leaves room for thinking and the answer.